Hana, a tooling developer, wanted Claude to write a mod for her, and she wanted it working from proper guidance on how mods are written, not from guesswork. Her first idea was to collect notes herself and paste them into the chat.

Claude Code v2.1.287 or later makes that unnecessary. The `/plugin-authoring` command loads the reference Claude works from when it writes a mod:

```
/plugin-authoring
```

Typing the command is optional, since Claude can load the reference on its own when Hana asks for a mod. Running it explicitly lets her bring it in herself before she describes what she wants.

The command is a skill supplied by a built-in plugin. Anyone who doesn't want it can turn that plugin off in `/plugin`, the command that manages Claude Code plugins.